"Not enough disk space to finish the import" is what Claude Desktop, connected to Claude for Government, reports when the computer's disk fills up during an import. Free up disk space, then run the import again. The second run skips conversations that already arrived. Before importing from Claude for Government Web, the web app, plan for 10 GB of free disk space.